**Showing a tip after a slash command's main work**

Users of a marketplace slash command in Claude Code can learn about extra options from a tip placed after the main functionality. Such a tip names one further option and mentions a `tips` argument that offers more. In the sample, whose placeholder name is `/command`, the two suggested invocations are:

```markdown
/command --fast [args]
/command tips
```

The first illustrates a `--fast` flag for speeding the command up, and the second leads to additional tips. The command-development skill's `marketplace-considerations.md`, in anthropics/claude-plugins-official, calls this approach progressive feature discovery.